A Kubernetes `ServiceAccount` annotated with `iam.gke.io/gcp-service-account` is bound to the Google service account whose email the annotation holds. On Google Kubernetes Engine (GKE), enable GKE Workload Identity on the cluster first, then apply:

```yaml
apiVersion: v1
kind: ServiceAccount
metadata:
  name: inference-worker
  namespace: prod
  annotations:
    iam.gke.io/gcp-service-account: inference-worker@my-project.iam.gserviceaccount.com
```

The GKE metadata server now returns tokens with the issuer, `email` claim and fetch URL seen on Cloud Run and Compute Engine (GCE). Anthropic's configuration for Claude API Workload Identity Federation (WIF) is therefore identical.